**Git Bash lookup order when `CLAUDE_CODE_GIT_BASH_PATH` is unset**

`CLAUDE_CODE_GIT_BASH_PATH` is the variable that points Claude Code on Windows at a particular Git Bash. Without it, Claude Code searches for `bash.exe` on its own, in this order:

1. The default install locations, `C:\Program Files\Git` and `C:\Program Files (x86)\Git`.
2. The `git` on your `PATH`, taking `bin\bash.exe` from that Git installation.

When Git is installed but Claude Code can't find it, compare its location with these two steps. Step 2 skips a `git` located in the launch folder, or beneath it under `node_modules` or a virtual-environment folder.